During a recorded webinar, Aiko shared her screen and later noticed that her Claude credential had been visible in a terminal window for several seconds. She has seen no misuse yet and is tempted to wait and watch.

Suspicion alone is enough to act: Anthropic recommends revoking a Claude API key immediately if it may be compromised, since anyone who uses it incurs charges on the owner's account. The steps take place in the Claude Console:

1. Log in to the Claude Console account.
2. Go to the API keys page at platform.claude.com/settings/keys.
3. Click the menu, shown as three horizontal dots, next to the key in question.
4. Select "Delete API key."

Aiko should follow these steps for the key that appeared on screen as soon as she has noticed the exposure.